`AnthropicFoundry` is the client class of the Anthropic SDK for Microsoft Foundry, the TypeScript library that accesses the Claude API via Microsoft Azure AI Foundry. It is a named export of `@anthropic-ai/foundry-sdk`, so the import puts the name in curly braces. An instance of the class sends messages to Claude.

```ts
import { AnthropicFoundry } from '@anthropic-ai/foundry-sdk';
```